**Environment key versus session token in openshell-policy: what's the difference?**

Scope and location. In the openshell-policy design for Claude Managed Agents (anthropics/claude-quickstarts), the environment key can claim any session queued to the worker environment. The poller and the first lines of `on-work.sh` hold it, and it never reaches a sandbox. The session token, also called the worker token, is narrower: it grants one session's routes for a short time. It is passed over stdin to that one sandbox's worker, and the dispatcher hook's `admit` step holds it briefly to read the session's agent. The session token never reaches files, arguments, environment variables or the stored sandbox definition.